**Searched `com.anthropic` for a tool-description annotation and found nothing. What am I missing?**

The annotations come from Jackson. For class-based tools in the Anthropic Java SDK, `@JsonClassDescription` describes the tool and `@JsonPropertyDescription` describes one parameter, and both add their text to the JSON schema derived from the class:

```java
import com.fasterxml.jackson.annotation.JsonClassDescription;
import com.fasterxml.jackson.annotation.JsonPropertyDescription;

enum Unit { CELSIUS, FAHRENHEIT }

@JsonClassDescription("Get the weather in a given location")
static class GetWeather {

    @JsonPropertyDescription("The city and state, e.g. San Francisco, CA")
    public String location;

    @JsonPropertyDescription("The unit of temperature")
    public Unit unit;
}
```

A parameter can be an enum, as `unit` shows. Keep the tool class top-level or `static` nested, because Jackson Databind cannot instantiate non-static inner classes. Offer it to Claude with `addTool(GetWeather.class)` on the beta `MessageCreateParams` builder.